Claude for M365 covers Claude for Excel, PowerPoint, Word, and Outlook. For enterprise administrators who deploy it, the product supports two kinds of preparation. An administrator can review the security architecture that applies to the deployment mode the organization has chosen, and can also connect audit logs, usage analytics, and spend tracking to enterprise tooling already in place. The usage analytics and spend tracking features apply when users sign in directly with their Claude accounts.